**Code review: a conversation builder being upgraded to Claude API version `2026-10-21`**

The pull request moves a Python service that calls the Claude Messages API on Amazon Bedrock to version `2026-10-21`. It assembles message history like this:

```python
messages = [
    {"role": "user", "content": [quoted_text_block]},
    {"role": "assistant", "content": [document_block]},
]
```

Here `quoted_text_block` is a `text` block that still has entries in its `citations` array, and `document_block` is a `document` block.

**Comment on the `user` message.** Under `2026-10-21`, a `text` block with a non-empty `citations` array is not accepted in a `user` message, and the API answers with a 400 error. Wrapping the block in a `search_result` block would not help, since the same rule covers `text` blocks nested there. Please strip the citation entries from `quoted_text_block` before it goes into this turn.

**Comment on the `assistant` message.** This line also fails. Placing a `document` block directly in an `assistant` message returns a 400 error in this version, so `document_block` must come out of that turn.

**Comment on the rollout.** The service routes some traffic to Claude 4.7 and some to an earlier Claude model. On Amazon Bedrock, `2026-10-21` is available only for Claude 4.7 and later models. The route to the earlier model should keep the API version it has today, which means the version cannot be one global setting for this service. Please make it depend on the model being called.

Changes requested on all three points.